Somebody who has an audio or video file, attached or linked, may want the words of that recording written out. The result could take the form of SRT-format subtitles or of a clean transcript showing times and speakers. In the Claude marketplace plugin Video to Text, made by Pagespool, this job belongs to the component named video-to-text.